`plugin/skills/k12-lesson-plan-creation/references/output.md` is the output contract of the `k12-lesson-plan-creation` skill in Anthropic's GitHub repository anthropics/k12-teacher-skills. The skill loads this file at Step 5, before it makes any document, and it does so on every path. Each rule in the file is a hard requirement for the content of the lesson documents. Appearance is outside its scope: the path decides how the documents look, through either `rendering/claude-artifact.md` or `rendering/docx.md`.